Will the newer model blow the budget? A nonprofit that offers open-source maintainers automated issue fixes runs Claude Fable 5.1 at its default effort and is eyeing Claude Fable 5.2.

The answer depends on the effort level, the Claude Platform setting that trades cost against intelligence. Anthropic compared them on 463 of the 478 problems in its SWE-bench Pro subset, those whose reference solutions also pass with no network access (scores are not comparable to the public leaderboard):

* Fable 5.1 at its default: 92.4% solved, $1.17 USD per solved task
* Fable 5.2 at `high`: 96.3%, $1.39 USD
* Fable 5.2 at `low`: 94.6%, $0.39 USD

At `low`, Fable 5.2 solved more tasks than Fable 5.1 at default for about a third of the cost. The nonprofit checks Fable 5.2's data retention requirements, then tests both levels on its own issues.